A publishing tool translates whole technical manuals with Claude Sonnet 5.5. Some translations run past 128K tokens, so the developer has been splitting each manual and stitching the pieces together afterward.

The 128K maximum output is the limit of the synchronous Messages API. On the Message Batches API, a beta header raises the ceiling to 300k output tokens:

```
output-300k-2026-03-24
```

Submitting the translation jobs as batch requests with this beta header allows a response of up to 300k tokens. The feature is in beta and applies to the Message Batches API.

Models that support it are Claude Sonnet 5.5, Claude Opus 5.5, Claude Opus 5, Claude Sonnet 5, Claude Haiku 5.5, Claude Opus 4.8, Claude Opus 4.7, Claude Opus 4.6 and Claude Sonnet 4.6. Batch requests are also 50% off, which lowers the cost of these long outputs.